**Skill or MCP integration? A decision guide based on the Skyline project**

Brendan MacLean uses both skills and MCP integrations with Claude Code on Skyline, the protein analysis software he leads as principal developer at the University of Washington's MacCoss Lab. Skills are an open format for giving agents capabilities and expertise. MCP integrations connect Claude to a project's data. His practice suggests how to choose between them.

**Is the gap one of knowledge about the project?** A skill fits. MacLean's most-used set includes a skyline-development skill, a version-control skill and a debugging skill.

**Is the gap one of working method?** A skill fits here as well. MacLean wrote his debugging skill to pull Claude away from "guess and test" mode, so that root cause analysis comes before any attempt at a fix. Skills can be triggered manually or automatically, and he tunes his most critical ones with explicit conditions.

**Would the skill repeat existing documentation?** It should point to the documentation instead. Under MacLean's "reference do not embed" principle, every skill refers into one central documentation knowledgebase and avoids duplicating its content. The result is skills that stay lightweight and are easy to maintain.

**Does Claude need access to real data?** MacLean's advice for legacy codebases is to build an MCP integration in that case. Test results, exception reports and support threads are his examples. On Skyline, Claude wrote an MCP server in Python that draws from three separate relational data streams on a LabKey Server, team email, and code with release tags on GitHub. It makes possible a daily morning summary of test failures, exceptions and open support threads.